On industry-standard benchmarks, Anthropic's largest models are more capable. A Claude Code user who expects Claude Fable 5, a larger model, to produce smarter output than Claude Sonnet is therefore right. That confirmation comes from Lydia Hallie, writing on claude.com on July 7, 2026, in her article about choosing a model and effort level in Claude Code.